Typing "approved" in the chat has no effect on a pending store change, such as a price update. A person must act outside the conversation: respond under the apply tool's always-ask permission policy on Claude Managed Agents, answer the console's confirmation prompt with the Agent SDK, or press the merchant portal button with the Messages API. This rule governs staged changes (proposed writes awaiting approval) in the merchant agent of the open-source Claude for commerce blueprint.